A bad autocompact in Claude Code is an automatic session summary that turns out particularly poorly. Anthropic reported in its April 15, 2026 guide that it has often found these can happen when the model can't predict where the work is going. In its example, autocompact fires after a long debugging session, and the next message is "now fix that other warning we saw in bar.ts", a warning the summary might have dropped. Context rot, the decline in performance as context grows, puts the model at its least intelligent point when compacting. One million tokens of context leave more time to run `/compact` proactively with a description of what comes next.